A freelance developer, Tomás, has been hired by an architecture firm to build a small dashboard showing how much each employee uses Claude. Before quoting the job, he wants to know what the firm must have in place so that his code can read those numbers.

The data comes from List User Activity, `GET /v1/organizations/analytics/users`, in the Claude API's beta organization analytics API. It reports activity metrics per user. Two conditions govern access. First, the endpoint is available to organizations on a Claude Enterprise plan, so Tomás should confirm the firm's plan. Second, the request must be made with an API key that has the `read:analytics` scope, so he should ask the firm for a key carrying that scope. With both in place, a first test request can be as small as:

```http
GET /v1/organizations/analytics/users?date=2026-04-14
```